A developer at a language school in Munich is embedding live lessons in the school's web portal. The meeting controls appear in English, and the teachers want them in German.

She is using Client View, the full-page mode of the Zoom Meeting SDK for Web, which is controlled through the global `ZoomMtg` object. Language handling lives under `ZoomMtg.i18n`, and the zoom-meeting-sdk-web-client-view skill in the partner-built Zoom plugin lists four calls for it:

```javascript
// Load language
ZoomMtg.i18n.load('de-DE');

// Reload language
ZoomMtg.i18n.reload('de-DE');

// Get current language
ZoomMtg.i18n.getCurrentLang();

// Get all translations
ZoomMtg.i18n.getAll();
```

The `load` call loads a language by its code, here `de-DE`, and `reload` reloads a language. To check which language is current, she uses `getCurrentLang()`. To get the full set of translations, she uses `getAll()`.